**Decision guide: skip it, mark it yellow, or mark it red**

The contract-review skill in Anthropic's Small Business plugin gives Claude guidance on how strongly to mark what it finds in a contract. Its gotchas file, a set of Good and Bad examples, supports the questions below.

**Is the clause boilerplate and fair?** If so, it is left out of the summary. The file's example is the confidentiality clause of a standard mutual NDA (a nondisclosure agreement that binds both parties) with a 2-year duration. That clause is market-norm, and the Good response skips it. Raising it as a red flag would destroy the summary's signal-to-noise ratio.

**Is the term longer than typical but common for this kind of counterparty?** In the file's example, such a term earns yellow. The case is Net-60 (payment due in 60 days) in a Fortune 500 vendor agreement. Net-30 is standard, but Net-60 is common in large enterprise procurement templates. The Good response suggests asking for Net-45 as a compromise, especially for recurring work, and adds that payment terms in a Fortune 500 template are often non-negotiable in the first engagement.

**Is a standard clause absent altogether?** An absent-but-standard clause is a red flag, and Claude is to label it with the word "Missing." An analysis limited to the clauses on the page could let a user sign in the belief that liability is limited when it is not.

**Is the term genuinely non-standard?** Among clauses that are present, these are the ones red flags are reserved for. The skill rations them because a user who sees too many learns to ignore the summary, and a summary in which every item is a red flag singles nothing out.